# Comparing four guardrails added to Claude Code in July 2026

Claude Code 2.1.212 (July 17, 2026) and 2.1.214 (July 18, 2026) introduced guardrails that act at different points in a session.

| Guardrail | Version | Trigger | Effect |
|---|---|---|---|
| `forceLoginMethod` (Enterprise) | 2.1.212 | A login | Enforced beyond the terminal |
| WebSearch limit | 2.1.212 | Search calls in a session | Limited to 200 by default |
| `docker` and `file` checks | 2.1.214 | Specific flags | Permission required |
| EndConversation tool | 2.1.214 | Severe abuse or jailbreak attempts | Claude can end the session |

The earliest check happens at sign-in. Enterprise `forceLoginMethod` had covered just the terminal, and 2.1.212 began enforcing it for VS Code extension, SDK, `setup-token` and `install-github-app` logins too.

The WebSearch limit counts tool calls over the whole session and exists to halt runaway search loops. Its default of 200 can be tuned with `CLAUDE_CODE_MAX_WEB_SEARCHES_PER_SESSION`.

The command checks hand the decision to the user. Commands with these flags had run without a prompt before 2.1.214:

- `docker`, including the Podman `docker` shim, with a daemon-redirect flag: `--url`, `--connection`, `--identity`, or Podman's remote mode
- `file` with `-m`/`--magic-file` or `-f`/`--files-from`, which had been auto-allowed as read-only

A user who sees a new prompt on a familiar `docker` or `file` command should look for one of those flags.

EndConversation differs from the other three because it is a tool that Claude itself uses. It lets Claude end sessions with highly abusive users or jailbreak attempts, a capability that claude.ai has had since 2025.